**Choosing between the two project analytics calls in Python**

Project analytics for an organization come in two item types, so the type that a program expects decides the call. `BetaAnalyticsSessionProjectActivity` items are served by GET /v1/organizations/analytics/projects, whereas `BetaAnalyticsProjectActivity` items are served by the longer path GET /v1/organizations/analytics/apps/chat/projects. A `SyncPageCursor` wraps either type. In the beta namespace of the Anthropic Python SDK, the short path is `client.beta.organization.analytics.projects.list(**params)` and the long one is `client.beta.organization.analytics.apps.chat.projects.list(**params)`.

```python
client.beta.organization.analytics.projects.list(**params)
# SyncPageCursor[BetaAnalyticsSessionProjectActivity]
client.beta.organization.analytics.apps.chat.projects.list(**params)
# SyncPageCursor[BetaAnalyticsProjectActivity]
```